Which skills a Claude Managed Agents (beta) session gets from a mounted GitHub repository is settled at session start. The platform looks for them a single time per session, in the repository state checked out at that moment. A skill added afterward falls outside that one discovery. To be found, the skills must be stored in the repository's root `.claude/skills` directory.